**Tabletop drill: an unfamiliar skill turns up after a merge**

This practice scenario is for teams running Claude Managed Agents (beta, header `managed-agents-2026-04-01`) in cloud sandboxes with a `github_repository` resource. Skills are directories of agent instructions, each with a `SKILL.md`.

**Scenario.** At 10:00 a session for an agent on `claude-opus-5-6` starts with the team's repository mounted. At 10:30 a pull request from an outside contributor is merged. Among its typo fixes is a new file, `.claude/skills/cleanup/SKILL.md`. At 11:00 a second session starts from the same branch. At 11:20 a maintainer notices the file and reverts it.

**Which session discovered the skill?** The 11:00 session did. The skill scan runs a single time, at session start, so the 10:00 session never picked up the 10:30 commit.

**Did the platform check the skill first?** It did not. Repository skills load with no review step, which is why a mounted repository counts as part of the agent's trust boundary.

**What could the instructions reach?** Session tools such as `bash` and `web_fetch` give a skill's instructions real effect, so the team should examine what the 11:00 session did.

**Does the revert clean up the 11:00 session?** It doesn't, because that push is also mid-session. A new session is needed to load the updated set of skills.

**How else could this have happened?** Any route to a commit works: a regular contributor or a compromised dependency as well as a merged external pull request. Editing an existing skill is as possible as adding one.

**What prevents it?** Mount only repositories you trust, and review `.claude/skills` before mounting one that accepts outside contributions.